**Which code people still review**

Regulated code and critical code still get a human reviewer in the AI-native software development lifecycle (SDLC). That is a narrower scope than the traditional SDLC, where people go through every line. What allows human attention to be reserved this way is layers of agentic review, part of the Deploy stage in Claude Academy's AI-native SDLC playbook.